**Q: Our IT team pushes MCP servers to Claude Desktop centrally. Since SSH sessions run on the remote box, those servers run there too, right?**

They don't. In a Claude Desktop SSH remote session, the Claude Code engine moves to the host, but two kinds of MCP server stay on the device side. A server added as a managed MCP server runs on the user's device or is reached from it. The same is true of a server that comes in a plugin in the `org-plugins` directory. Where a server runs follows from how it was added, so a server from either of those two sources remains with the device even while the session itself runs on the SSH host.